Felix runs a two-person web agency and wants a regular security check over an entire client repository, including code that no pull request has touched lately.

The ci-review skill of the Claude Security plugin for Claude Code, which the plugin's GitHub Action runs, has a branch scan for this. It applies when the probe file `.git/claude-security-probe.json`, which holds the run's settings, has `branch_scan` set to `true`. The skill then follows the plugin's scan-codebase recipe over the whole repository, unscoped, and sets `focus` by the recipe's size gauge.

Once the recipe's redactor has finished, and if a report was rendered, the skill writes the completion mark: a file named `CLAUDE-SECURITY-COMPLETE`, holding `complete`, in the report directory. Felix gets a few sentences stating what was scanned, how many findings there are, and the stamped verification status.